**Q: What is the `betas` list on `anthropic_beta_telemetry_destination` for, and what do I do if one of the values stops being accepted?**

The optional `betas` argument is a list of strings to send in the `anthropic-beta` header. These values are sent in addition to the `betas` set on the Anthropic Terraform provider itself, rather than in place of them. Changing only this list updates the resource in place, so the OpenTelemetry destination is not replaced.

If the API stops accepting one of the values, correct the list in your configuration and then apply with refresh turned off:

```shell
terraform apply -refresh=false
```